# Troubleshooting: An MCP Client Will Not Authorize Against a Server

**Symptom:** A Model Context Protocol (MCP) client built to authorization specification version 2026-07-28 stops before completing authorization. The checks below follow from the requirements of that version.

## Check 1: Is PKCE advertised in OAuth 2.0 Authorization Server Metadata?

PKCE is the mechanism that protects authorization codes with a secret verifier-challenge pair created by the client. OAuth 2.1 and the PKCE specification give clients no discovery mechanism for it, so MCP requires clients to depend on the authorization server's metadata. When `code_challenge_methods_supported` does not appear there, the server does not support PKCE and the client MUST refuse to proceed. A client that halts here is behaving correctly, and removing the check would break a MUST.

## Check 2: Does the server use OpenID Connect Discovery 1.0?

This case can be surprising, because OpenID Provider Metadata does not define `code_challenge_methods_supported`. OpenID providers commonly include the field, but MCP does not let a client assume it. The client MUST confirm that the field is in the provider metadata response and MUST refuse to proceed when it is absent. The remedy lies with the authorization server, which MUST include the field in its OpenID Connect Discovery 1.0 metadata to be compatible with MCP.

## Check 3: Does any address use plain HTTP?

MCP implementations MUST follow OAuth 2.1 Section 1.5, "Communication Security," which covers two kinds of address:

| Address | Requirement |
|---|---|
| Authorization server endpoint | MUST be served over HTTPS, in every case |
| Redirect URI | MUST be `localhost` or use HTTPS |

The `localhost` alternative is stated for redirect URIs. Move any nonconforming address to HTTPS.